**Q: I have two tools, one that pings a supervisor and one that publishes the price change. Which should be gated?**

Gate the one that publishes. In a Claude Managed Agents (beta) session with async tools, the agent calls tools from scripts and can keep working while a call is open. A custom tool that asks a supervisor for approval doesn't halt that other work, so the price change could be published while the supervisor's answer is still outstanding.

There are two ways to attach the approval to the action. You can set `always_ask` on the tool that performs it, so the call needs confirmation before it starts. Or you can check the approval inside your own code that carries out the change. For a custom tool, your client has to hold the call until you allow it.